**One rule for documentation folders, whatever each team says**

Lena is a technical writer who fixes typos across forty repositories. Each team's review rules catch her small edits differently, and the administrator has agreed that one approval should be enough for top-level `docs` folders everywhere.

The fit in Claude Approvals is `nested: bypass` on a rule in the organization policy, which lives in the config repository. When that rule has a `verdict` and applies to a file, it bypasses the repository's rules for that file.

```yaml
# .claude/approvals.yml, in claude-config, under rules
  - purpose: "Docs changes take one person."
    paths: ["org:*/docs/**"]
    nested: bypass
    verdict: { claude: comments, seats: 1 }
```

The administrator should check how far this reaches. The bypassed rules include stricter repository rules and ones marked `inherit`, and the rule also bypasses the organization's own `overwrite` rules.